**What each environment `config` type contains (Claude Compliance API)**

The `anthropic_cloud` config, used for Anthropic-hosted environments in activities from `GET /v1/compliance/activities`, is the only environment config type in the Claude Compliance API that summarizes settings. It covers the networking mode, the size of the host allowlist, the size and SHA-256 digest of the init script, and how many environment variables and packages are set. The `byoc` (self-hosted) and `bridge` (customer-run machine) configs list only their `type` field.

```json
{ "config": { "type": "byoc" } }
```